An IT administrator at a company on Claude's Enterprise plan gets a ticket from a sales rep. The rep told Claude to stop asking before it sends email from his Google account, yet a prompt still appears, and he reports it as a bug.

For the Gmail connector, this can be expected. On Team and Enterprise plans, Claude can still ask before it makes a change to email, even when the tool is set to **Always allow** under **Tool permissions** or the conversation's **Permission mode** is **Auto**. On those plans an Owner or Primary Owner can also limit the approval choices that members have.

The administrator can tell the rep to read each request and select **Allow once** to approve that change. If a choice seems to be unavailable, an Owner or Primary Owner is the person to ask.